An electrician has two logins at the same bank, one personal and one for his contracting business. His personal login is already connected to Claude, and when he signs in with the business one, Claude says the bank is already linked.

The option he needs in Personal Finance, a beta feature on Pro, Max, and Ultra plans in the US, is "Keep both." It is meant for a second login at the same bank, such as a joint or business account.

He should check for overlap. Suppose one credit card appears under both logins. Claude counts that account once when the bank shows it the same way under each login. When the bank shows it differently, the account may be counted twice in his totals.